**Ineligible end customers of a promptable offering**

Ineligibility for Enterprise Frontier Safeguards (EFS) or zero data retention (ZDR, on certain models) doesn't shut an end customer out of a promptable offering on Claude Platform. A promptable offering is one where your own customers give Claude open-ended instructions and get open-ended output. Those who aren't eligible can still be served, under standard data retention and human review. Covered models (https://support.claude.com/en/articles/15425695-covered-models) describes that arrangement.